**I've been told to avoid `openURL` for opening links in Zoom Virtual Agent. True?**

True, according to the Virtual Agent 5-Minute Runbook in the partner-built Zoom plugin of Anthropic's GitHub repository anthropics/knowledge-work-plugins. Its drift check step says to treat the `openURL` command path as legacy/deprecated and to prefer DOM links or `window.open`.

For Android and iOS apps, the same runbook has a related item in its native bridge step: verify that a URL policy is implemented for `target="_blank"` links and `window.open`. A mobile integration that moves off `openURL` to `window.open` should therefore confirm that this policy is in place.